An editor checking a draft trial forecast sees a full section on one input and a single table row on another. She needs a way to judge whether the balance is right without relying on taste.

The style guide of Anthropic's Clinical Trial Forecast skill offers what it calls a useful test. The words spent on a parameter should be roughly proportional to its swing in the tornado, meaning how far that parameter moves the estimate. The guide also sets a floor: anything below about 2 percentage points of swing is a table row, not a section. She can compare each parameter's swing with the space it receives. A parameter under that floor that has its own section should be reduced to a row. The test serves the guide's rule that prominence follows what carries the forecast's uncertainty.